**Changing one site's shift pattern without losing other settings**

Suppose a plant with two sites, such as the Fairview and Brantford of the example profile, changes its shift pattern at one of them. The update to the plant's stored profile touches a single site block, and unrelated settings are not erased along the way. That limit comes from the Claude for Manufacturing plugin's config profile contract (the onboarding skill's `config-profile.md`), under which reconfiguring the `## Plant context` profile never wipes configuration unrelated to the change.